**I assumed every Opus-class model runs at high effort out of the box. True across the lineup?**

No. The default of the effort parameter, which steers how much a model thinks under adaptive thinking, is set per model. On the Claude API the defaults are:

- `high`: Claude Opus 4.6 and Claude Fable 5.2
- `medium`: Claude Opus 5.6, Claude Sonnet 5.6, and Claude Haiku 5.5

The two Opus models differ, then. A request that omits effort runs at `high` on Claude Opus 4.6 and at `medium` on Claude Opus 5.6, so changing only the model ID also changes the effort level. When you compare the two models or migrate between them, account for that difference or set the effort parameter explicitly instead of relying on the default.